Sam tests tool servers all day from a terminal chatbot. To start a fresh topic, he kills the program and launches it again, which also restarts the server.

The `chatLoop` method of the TypeScript client in the Model Context Protocol (MCP) tutorial "Build an MCP client" (docs version 2026-07-28) makes that unnecessary. It reads queries with Node's `readline` at a `Query: ` prompt and trims them. Typing `clear` resets `this.messages`, the stored conversation with Claude, and returns to the prompt. Typing `quit` exits the loop, and empty input is skipped:

```typescript
if (message.toLowerCase() === "quit") break;
if (!message) continue;
if (message.toLowerCase() === "clear") {
  this.messages = [];
  console.log("\nConversation cleared.");
  continue;
}
```

Because of `toLowerCase()`, `QUIT` and `Clear` work as well. Any other input goes to `processQuery`, which sends it to Claude.